**Q: I review prep docs that our advisors generate with the pre-meeting skill in the Claude for Financial Advisors plugin. Can I trace a number back to where it came from?**

Yes, wherever the connected system said where its answer came from. The pre-meeting skill has Claude keep that provenance so the advisor, or anyone reviewing the doc, can check a figure against the system that gave it. A citation that a read returned after a value stays beside that figure, or it goes in a numbered note under the table, with the figure pointing to the note. The skill forbids moving a citation to another figure, and it forbids dropping one.